**Show me the alias boilerplate for an app on `anthropic` Python SDK 1.x, and how I confirm it worked.**

These are the very first lines of the application's entry point, in this order:

```python
import httpx2

httpx2.alias_httpx()

import httpx  # now the httpx2 module
```

`httpx2` is the fork of `httpx` that SDK 1.x uses for HTTP. After the third statement, the name `httpx` refers to the `httpx2` module, so the expression `httpx.Client is httpx2.Client` is true, which gives you a quick check. The effect covers the whole process and also maps `httpcore` to `httpcore2`.

Order matters: if `httpx` or `httpcore` is imported before the call, you get a `RuntimeError`. Use this pattern in applications only; libraries edit their imports.